Five of the Claude API's six optional tool definition properties trigger a 400 error on one particular Anthropic-provided tool. Marking it strict fails, deferring it for tool search fails, and so does giving it a caller list, sample inputs or a streaming mode. Only a prompt-cache breakpoint, set with `cache_control`, is accepted. This matters because `defer_loading` is otherwise available on all tools and `strict` on most of them. The exception is the client tool from async tools whose `type` is `wait_20261101`: the wait tool.